The `/effort` command in Claude Code changes the effort level, which is how hard the model works, in three ways. Run with no arguments, it opens an interactive slider. Followed by a level name, it sets that level directly. With `auto`, it resets to the model default:

```
/effort
/effort auto
```

The `/model` command also has an effort slider, adjusted with the left/right arrow keys while selecting a model. Both methods apply to the current and future sessions, except that max chosen this way remains session-only.